Grace handles purchasing for a design agency's engineering group. She heard that an administrator claimed free credits for automated code reviews, and she wants to know which offer it was and when it runs out.

The Claude Compliance API logs this as a `claude_code_review_promo_enrolled` activity, recorded when an organization admin enrolls the organization in a Claude Code Review promotion, for example by claiming promotional credits.

```
GET /v1/compliance/activities?activity_types[]=claude_code_review_promo_enrolled
```

The required `promo_id` identifies the promotion. The `expires_at` field, in date-time format, gives the moment when the organization's promotional access or credits expire. Because `expires_at` is optional and can be null, Grace may find an enrollment with no date attached.